`url_not_allowed` on every web call from a roster agent points to a possible mismatch of allow-lists in a Claude Managed Agents multiagent session (beta). A roster agent is one that the coordinator agent can delegate to, and its `allowed_domains` list is intersected with the coordinator's. If the two lists have no domain in common, `web_search` and `web_fetch` remain present as tools but nothing passes. The fix is to keep the roster agent's `allowed_domains` inside the coordinator's allow-list.